If a platform adds text to a user message in a customer's Claude request, the team of a customer who holds their own bucket can see that text in any readable copy made for the request. Such a copy also contains Claude's responses and tool calls together with their results. In Enterprise Frontier Safeguards (EFS), these readable copies are named Transcripts.